**Q: We close the books separately for two regions and keep a long pricing matrix. Would our Claude plugin need one skill per region, with the matrix pasted in each time?**

Neither is necessary. Skills, the knowledge and workflows inside a Claude plugin, can accept inputs, so one skill can serve both regions:

```
/close-package North America
/close-package Europe
```

Both commands run the same process, and only the scope differs.

As for the matrix, a skill can carry supporting reference documents, and Claude loads them when they are relevant. Pricing matrices are one typical example, along with playbooks and compliance frameworks. Include yours with the skill instead of pasting it into each prompt. Plugins come with all paid Claude plans.